A property-listing service generates home descriptions with Claude. In its web app, agents pick features from dropdown menus and can't type anything else. The same service also offers an API for large brokerages, and that endpoint passes any text along to Claude without the restriction. The team judged the product non-promptable after looking only at the web app.

A non-promptable offering needs limits that the product enforces, and one guardrail for keeping them working is to check for workarounds: other ways to reach Claude that skip the limit. If your web app has a limit but your API doesn't, the offering might still be promptable.

The developer should list every route by which end customers reach Claude, see whether the limit applies on each, and close the API gap. If the gap can't be fixed promptly, the offering is treated as promptable.